Transport Security is within the scope of the Model Context Protocol (MCP) Transports Working Group. It refers to security requirements for bindings and envelopes, such as Origin validation, TLS, mTLS and certificate handling, and the group coordinates these with the Security IG. Credential carriage, meaning how a binding carries credentials, has a different partner: it is coordinated with the Auth IG.